**Four mistakes newcomers make with Claude Developer API keys, and the fix for each**

A Developer API key is the secret that you create in the Claude Console and send with requests to Claude.

**1. Overlooking Linked account.** This setting decides the key's type at creation. Pick yourself for a personal key when only you run the tool. Pick a service account for a service account key when the workload is shared or unattended. **Not linked** produces a workspace key, which is legacy and shouldn't back a new integration.

**2. Assuming the organization user role rules out keys.** Workspace roles can grant what you need. As a Workspace Developer, Workspace Limited Developer or Workspace Admin, you can create personal keys scoped to that workspace, as well as legacy workspace keys in it. Open the API keys page and click **Create key**. Should the dialog open by offering other ways to connect, click **Somewhere else**. Finish by setting **Scope** to the workspace where you hold the role.

**3. Trying to get past a disabled button alone.** When **Create key** is missing or disabled, or the Console reports that you lack permission, take it to an organization admin. The admin has three remedies: a different role for you, a change to the key creation settings, or a service account key made for your workload.

**4. Expecting to revive an expired key.** Past its expiration, a key earns a 401 `authentication_error` on each request. You can delete it, but you can't reactivate it, so access returns only through a new key. Anthropic does send an email before expiry, under two limits: it goes to the key's creator, and it applies when the key lasts at least 3 days.